# What the Zoom plugin's Video SDK Flutter preflight runbook is for

Anthropic's GitHub repository `anthropics/knowledge-work-plugins` includes a partner-built Zoom plugin, a Claude plugin for planning, building and debugging Zoom integrations. One of its files is the Video SDK Flutter 5-Minute Preflight Runbook, stored at `partner-built/zoom-plugin/skills/video-sdk/flutter/RUNBOOK.md`. It is a short checklist for developers working on a Zoom Video SDK integration for Flutter, and its opening instruction is "Use this before deep debugging."

The runbook is explicit about its own standing. The entrypoint of the skill is `SKILL.md`, and the runbook describes itself as an operational convention that is recommended, not as a required skill file. It also carries a caution about identifiers: SDK and API names can drift by version, so a developer should validate the current names against the docs or raw docs before release.

Its first numbered check concerns the integration surface, meaning which Zoom SDK the app is built on. The developer confirms that the app is a Video SDK custom session flow for Flutter and not Meeting SDK. A second question follows: whether the app's UI and state are driven by session events. The runbook wants them to follow session events and not meeting semantics.

The same first check adds a requirement for wrapper platforms. In the runbook's words, "Wrapper platforms require JS/native bridge synchronization checks." A developer who has confirmed the SDK and the event model therefore still has the bridge between the JS and native sides to examine before moving on to the second check, which covers credentials.